Preserved thinking is a Messages API check on thinking blocks, the encrypted records of reasoning that Claude may produce before an answer. The API returns an error when the system prompt, tools, or messages that come before a prior thinking block have been modified. On Claude Fable 5.2 and Claude Mythos 5.2, preserved thinking applies to all API accounts. The date an account was created makes no difference on these two models, so accounts opened before August 31, 2026 are covered just like newer ones.